**Q: I want to give Claude a note about a document, but I don't want that note showing up as a cited source. Is there a way?**

Yes, use the optional `context` field. In the Claude API's citations feature, which lets Claude point to the passages behind its claims, a document block accepts a `context` string. It goes at the top level of the block, next to `type`, `source`, `title` and `citations`. It does not go inside `source`.

```python
document = {
    "type": "document",
    "source": {"type": "text", "media_type": "text/plain", "data": "Points expire 12 months after they are earned."},
    "title": "Loyalty Program Details",
    "context": "This article has not been updated in 12 months.",
    "citations": {"enabled": True},
}
```

Claude can draw on the `context` text when it shapes its answer, but that text is never available for citation. Anything you do want cited belongs in the document's `source`.